**`AskUserQuestion` and `_meta["anthropic/requiresUserInteraction"]`**

`AskUserQuestion`, along with any MCP tool whose server sets `_meta["anthropic/requiresUserInteraction"]`, counts as a tool requiring user interaction in the Claude Agent SDK. Calls to these tools fall through to the `canUseTool` callback even when an allow rule matches. Under `dontAsk` mode both kinds are denied instead, since that mode turns each prompt into a denial. The MCP annotation requires Claude Code v2.1.199 or later.